Claude Tag, which puts Claude in a team's Slack channels, is not permitted in a Claude organization that has any of three configurations: Zero Data Retention (ZDR), customer-managed encryption keys (CMEK), or Anthropic's HIPAA configuration for Claude Code and Cowork in local mode. When other Claude products need one of these, the company can ask its account team about a separate Claude organization to hold the Slack pairing.